**`cache_control` at two levels of a request**

`cache_control` sets prompt cache breakpoints on the Claude API from either of two positions. On an individual content block it is an explicit marker. At the top level of the request it enables automatic caching, where the system picks the position. One request may contain both. Two documented cases return a 400: explicit markers already fill all 4 breakpoint slots, or a marker on the last block has a TTL different from the top-level field's.

```json
{
  "cache_control": {"type": "ephemeral"},
  "system": [
    {"type": "text", "text": "<style guide>", "cache_control": {"type": "ephemeral"}}
  ]
}
```